A research assistant built by Tomasz, a data journalist, searches archives and reads results for hours. He wonders why the token count climbs so fast and whether he should worry about the size of the history before it actually overflows.

The cause is the shape of the work. Tool-heavy workflows and long conversations quickly consume the token context window, which is why long-running agentic tasks often exceed context limits. Overflow is only one risk: managing context also helps avoid performance degradation and context rot.

The Claude Cookbook recipe on automatic context compaction, published November 24, 2025, offers a remedy in the Anthropic Python SDK, version 0.74.1 or later. The `compaction_control` parameter replaces the history with a model-written summary once usage exceeds a configurable threshold. On Opus 4.6, the recipe recommends server-side compaction instead.